Progress and completion badges for Claude Academy courses are viewed by signing in at academy.claude.com. A learner who looks for them in a Claude conversation will find them missing, even while Claude is reading Academy lessons and tutorials there. Public learning content is all that the Claude Academy connector reads, and it involves no account or sign-in.